How much is a company spending on premium-priced Claude speed, and how heavily is it being used? A single response answers only part of that, since its `usage.speed` value says whether that one call ran at `"fast"` or `"standard"`. For the wider picture of fast mode usage and costs across a whole organization, Claude Platform provides the Usage and Cost Analytics API.